Shortcuts in Claude in Chrome are the way to save a workflow for users who still have the classic side panel. Clicking the shortcut icon below a previous prompt saves that prompt as a shortcut. This takes the place of asking Claude to save the workflow as a skill, which is the method otherwise used for repeated tasks such as product comparisons. Claude in Chrome is a browser extension for paid plan subscribers.